Could a Java interceptor that inspects requests see which API version the SDK applied by default? In v2 of the Claude API Java SDK it could not, because the backend attached that header only once interceptors were done. The release for API version `2026-10-21` moves the job to the client and does it ahead of the interceptors, so the default `anthropic-version` header is present when they run. One consequence is that an interceptor setting its own version must call `replaceHeaders`, since `putHeader` now produces a second value.